**How to filter single-cell data before using scvi-tools**

These steps follow the data preparation reference of the scvi-tools skill in Anthropic's Bio-Research plugin. They assume an AnnData object called `adata` with raw counts in `adata.X`, and scanpy imported as `sc`.

1. Filter cells by gene number as standard quality control (QC). The lower bound is 200 genes and the upper bound is 5,000.

```python
sc.pp.filter_cells(adata, min_genes=200)
sc.pp.filter_cells(adata, max_genes=5000)
```

2. Flag mitochondrial genes if the mitochondrial percentage is not already present. Human names begin with `MT-` and mouse names with `mt-` or `Mt-`, so all three prefixes are tested. Compute the QC metrics next, and keep only cells whose `pct_counts_mt` is below 20.

```python
adata.var['mt'] = (
    adata.var_names.str.startswith('MT-') |
    adata.var_names.str.startswith('mt-') |
    adata.var_names.str.startswith('Mt-')
)
sc.pp.calculate_qc_metrics(adata, qc_vars=['mt'], inplace=True)
adata = adata[adata.obs['pct_counts_mt'] < 20].copy()
```

3. Filter genes, with a minimum of three cells.

```python
sc.pp.filter_genes(adata, min_cells=3)
```

4. Copy the raw counts into a layer before normalizing anything. The reference labels this step critical. scvi will use this layer even if the data is later normalized for gene selection.

```python
adata.layers["counts"] = adata.X.copy()
```

5. Select highly variable genes (HVGs) and subset to them. According to the reference, scvi-tools works best with 1,500–5,000 HVGs, and its examples choose 2,000 through `n_top_genes=2000` in `sc.pp.highly_variable_genes`. After selection has filled `adata.var['highly_variable']`, drop the remaining genes:

```python
adata = adata[:, adata.var['highly_variable']].copy()
```